The cache lifetime in Claude's prompt caching is 5 minutes by default, and it is one of the things to check when caching does not behave as expected. Confirm that your calls are made within that window. A second check concerns size: the content being cached must reach at least the minimum number of tokens, and that minimum depends on your model and your platform.